**`GET /api/0/organizations/{org}/events/` in Sentry**

This endpoint is Sentry's cross-project, column-selectable event query, known in the UI as "Discover" or "Explore". It takes a repeatable `field` parameter (for example `title`, `count()` or `p95(transaction.duration)`) plus `query`, `sort`, `per_page`, `project`, `environment`, `dataset`, and either `statsPeriod` or `start`/`end`. As listed by the sentry-api skill in Anthropic's claude-tag-plugins repository, `dataset` can be `errors`, `logs`, `profile_functions`, `spans`, `tracemetrics` or `uptime_results`; `transactions` and `discover` are legacy values.

```
GET /api/0/organizations/{org}/events/?field=title&field=count()&dataset=errors&statsPeriod=24h
```